**Q: Can Claude give me a monthly recap of a Brand24 project, and what would be in it?**

With the Brand24 app for Claude, the sample prompt for a recap is "Summarize my project from the last 30 days." The Brand24 listing says this returns a concise overview covering four things: key trends, spikes in mentions, sentiment changes and the most important discussions. The summary is drawn from your Brand24 data, which the app makes available through conversation with Claude so that you don't have to export a report or go through the mentions manually.